**Q: To remove one bad version of a skill while keeping the skill itself, is `skills.delete` what gets checked?**

No, the check is for `skills.update`. In Claude Models on Google Cloud (Anthropic managed), that IAM permission covers both changes to a skill's versions: creating one with `POST /v1/skills/{skill_id}/versions` and deleting one with `DELETE /v1/skills/{skill_id}/versions/{version}`. The other two write permissions apply to the skill as a whole. `skills.delete` authorizes `DELETE /v1/skills/{skill_id}`, and `skills.create` authorizes `POST /v1/skills`. If you use predefined roles, `roles/claude.user` and `roles/claude.admin` each hold all three of these permissions, while `roles/claude.viewer` holds none of them and can't remove a version.